Version-specific mistakes in a Claude API upgrade normally show up in cleanup rounds, JetBrains observed. The company said teams can get a stronger first pass, and help in avoiding those mistakes, by handling the upgrade as "a guided IDE workflow" on JetBrains IDEs and Junie. What enables that workflow, in JetBrains' telling, is the Claude API skill, which Anthropic names claude-api.